**Confused about ordering: the API's diagnosis is supposedly the best evidence, yet I'm told to diff requests first. Which is it?**

Both, since one ranking is about strength and the other about sequence. For finding the history edit that breaks preserved thinking on a model like Claude Fable 5.1, the evidence ranks this way:

1. the API's own diagnosis
2. a diff of consecutive request bodies
3. the code

The working order starts with the lower two. Diffing and reading code tell you where to look before you spend money on replays. They matter again afterwards: the API names the shape of an edit, for example `pattern=first_message_rewritten` in the Claude API's diagnosis header, and the diff and code read are what localize that break to a line of code.